**Adding instructions while keeping the default system prompt**

A workflow that wants extra instructions on top of the default system prompt, the way the v0 `custom_instructions` input added them, needs the flag that appends:

```yaml
claude_args: |
  --append-system-prompt "Focus on security"
```

Choosing `--system-prompt` instead would leave none of the default in place, since that flag swaps out the whole prompt. The appending flag, `--append-system-prompt`, is the one that preserves v0 behavior in the `claude_args` input of Claude Code Action (`anthropics/claude-code-action`).